**Setting fields read by `Sweep` in `latency_stats.py`**

`Sweep`, part of `latency_stats.py` in the Claude Cookbooks, reads task attempts from the latency optimization result files. Among other fields, it reads `round`, the six `Config` fields and `caching`:

```
round
model, effort, thinking, speed, loop, commentary
caching
```

The middle line lists the `Config` fields. `caching` is "on" in `sweep.jsonl` and "off" in `baseline.jsonl`, and the latency optimization notebook's Prompt caching section relies on it to compare the baseline with and without caching.